**I assumed Claude Academy's AI Fluency for Students course was a collection of prompt tricks and tool walkthroughs. Am I wrong? I've used chatbots for two years and don't need more of that.**

Yes, that assumption is mistaken. AI Fluency for Students deliberately does not center on temporary tips, prompts or specific tools. What it teaches are enduring principles that help a student make thoughtful decisions about when to use AI and how to use it. One of the key takeaways from the opening lesson says that AI Fluency, which the course defines as using AI effectively, efficiently, ethically, and safely, goes beyond prompts and tools. The topics reflect that focus: the 4D Framework, AI as a learning partner, AI in career planning, and being "the human in the loop."